An array-rooted `outputSchema`, such as the one the `get_alerts` tool uses, is a feature of the `2026-07-28` revision of the Model Context Protocol (MCP). A Rust client reaches it only by negotiating that revision. Connecting through rmcp's plain `serve` method does not get there, since `serve` by itself never goes beyond the legacy `initialize` handshake. The setting that makes current-revision features reachable is `ClientLifecycleMode::Auto`, handed to `serve_with_lifecycle` as its second argument:

```rust
ClientLifecycleMode::Auto {
    preferred_versions: vec![ProtocolVersion::V_2026_07_28],
    legacy_version: Some(ProtocolVersion::V_2025_11_25),
}
```